# Every gateway request fails with 401 despite the right credential

A `401` on all Claude Code requests through an LLM gateway, even with the expected credential in place, calls for a look at the request contents. Confirm that the gateway, and the upstream it forwards to, accept `tool_reference` blocks, `defer_loading` tool fields, and the enabling `anthropic-beta` header, all of which Claude Code sends by default. They belong to tool search, a feature that stayed off behind gateways in versions before v2.1.304 unless `ENABLE_TOOL_SEARCH` turned it on.